The early termination pattern loops over candidates and quits at the first success. It belongs to programmatic tool calling, the Claude API feature where Claude's code calls a developer's tools through code execution version `code_execution_20260120` or later. In this Python example, a `"healthy"` status from `check_health` prints the endpoint and triggers `break`, so the remaining endpoints go unchecked.

```python
endpoints = ["us-east", "eu-west", "apac"]
for endpoint in endpoints:
    status = await check_health({"endpoint": endpoint})
    if status == "healthy":
        print(f"Found healthy endpoint: {endpoint}")
        break  # Stop early, don't check remaining
```